**clau.de/plugin-directory-submission**

The address clau.de/plugin-directory-submission is where community plugins for Claude Cowork and Claude Code are submitted, according to the README of anthropics/claude-plugins-community. Contributors cannot add a plugin by editing that repository on GitHub: any pull request opened directly against it is closed automatically. All of its changes flow from Anthropic's internal review pipeline. The repository itself is now deprecated.